Three certificates are listed for a coworking chain's connection between Claude and its room-booking server, and the team can match only one. They lost a signing authority last spring, never noted its fingerprint, and a live proxy may still depend on it. The administrator suggests revoking whichever of the two extras looks stranger.

The Claude Enterprise MCP tunnel check rules that out. All three conditions of its exception for an unrecorded certificate authority (CA) hold: an additional-CA case applies, a running proxy might still serve that CA, and no fingerprint is on record. The Owner therefore revokes no certificate on this tunnel and contacts the Anthropic account team. Tokens are still checked.

The lost CA accounts for just one certificate. If no cluster or host uses the other and no Owner recognizes it, the team leaves it unrevoked and responds to a compromised tunnel.